The title Claude 4 System Card names a generation and no single model, and the document covers the Claude 4 models as a group. Anthropic hosts it at https://www.anthropic.com/claude-4-system-card. Claude Opus 4.1 is handled separately: the Claude Opus 4.1 System Card, at https://www.anthropic.com/claude-opus-4-1-system-card, gives detailed documentation of that one model. A system card is the document in which Anthropic describes a Claude model in detail.